A systems administrator reviews the shell commands that Claude Code runs on her servers. She notices that a copy command can be written two ways, by its short name or by its full location on disk, and asks whether both forms are checked alike.

As of Claude Code 2.1.321 they are. That release changed `cp` and `mv` spelled by a path, such as `/bin/cp`, to get the same path checks as plain `cp` and `mv`. These two spellings are therefore treated the same way:

```bash
cp
/bin/cp
```

The change covers both the copy command and the move command. For her review, this means that on 2.1.321 writing out the program's path does not give a command different path checks from those that the short name receives.